**Can I compact right after Claude asks for a slow tool?**

*One of my tools takes a while to run. That idle time looks perfect for summarizing the history, including the assistant turn that just called the tool. Any catch?*

There is one. The Claude API rejects an on-demand compaction request (beta `compact-2026-09-04`, field `"compaction": {"type": "summarize"}`) when its last assistant turn is still waiting on a tool result. A history that ends on the unanswered tool call is exactly that case. Send the tool results first, then compact. The compaction request must also carry exactly the `messages` of a request you already sent, so the request that delivered the tool results is a natural one to reuse.